To keep a single-value header from going out twice, SDK code replaces the existing value and does not append a second one. List-valued headers get different treatment: new values are added to the existing ones and duplicates are removed, with no overwriting. This pair of header rules belongs to the client library design rules in the `CLAUDE.md` file of the `anthropic-sdk-typescript` repository.